The results of risk detection in self-hosted Claude Managed Agents can be wrong or incomplete in three ways. Claude Haiku 5.5, the model that reviews agent sessions, can miss risky behavior. It can also flag a session by mistake. In addition, checks skip very large sessions, so those sessions go without a review.